High compaction thresholds, 100k to 150k tokens, delay the moment when the Anthropic Python SDK's `tool_runner` (SDK 0.74.1 or later) replaces conversation history with a summary. The November 24, 2025 Claude Cookbook recommends this range of `context_token_threshold` for tasks that require substantial historical context. Compaction happens less often, so more raw detail survives, but each API call costs more.

```python
compaction_control={"enabled": True, "context_token_threshold": 150000}
```

The guideline concerns SDK-based compaction through `compaction_control`. For Opus 4.6, server-side compaction is the option the cookbook recommends.